**How an approved organization can lose CVP access by serving customers**

Removal from the program is a possible consequence when an organization uses its access to serve customers through a service or product that Anthropic has not explicitly approved. Holding an access tier covers internal use, meaning security work on the organization's own code, products, and infrastructure, but it does not authorize customer offerings. Serving customers without that explicit approval breaks the terms of the Cyber Verification Program (CVP), Anthropic's access program for verified security professionals.